**Q: New admin here. Can I just paste our OpenTelemetry config, auth header and all, into the variables of a Claude Code cloud environment?**

Paste the config but not the auth header. Variables added to an Anthropic-hosted cloud environment configure telemetry only for the Claude Code sessions that run in that environment, and this is the route that reaches Claude Tag sessions. The catch is visibility: any person who uses the environment is able to read its variables. A credential, for example a collector token in `OTEL_EXPORTER_OTLP_HEADERS`, would be exposed to all of them, so keep it out. When the collector needs authentication, configure the entire export through your organization's server-managed settings, bearing in mind that those settings don't configure Claude Tag sessions.